**Managing RelativityOne workspaces through Claude**

Workspace management in RelativityOne can be reached from Claude through five tools. Creating and editing are handled by `relone_create_workspace` and `relone_edit_workspace`, while `relone_list_workspaces` and `relone_get_workspace` are named for listing workspaces and getting a single one. A fifth tool, `relone_list_workspace_templates`, lists workspace templates. The plugin that supplies them is Relativity, found at claude.com/marketplace/plugins/relativity.